A freelance bookkeeper read in October 2024 that Claude could run code on his files, and he wanted to know where to switch it on. The feature was the analysis tool, which Anthropic launched on October 24, 2024 as a feature preview that let Claude write and run JavaScript in Claude.ai. Anthropic's instructions at launch were short. A user could turn on the analysis tool feature preview by logging into Claude.ai. To manage all feature previews, the user clicked on their name in the bottom left corner. The bookkeeper would have logged in and looked for his own name there. Those steps date from the launch; on November 5, 2025, Anthropic said the tool was being replaced by code execution capabilities.